A tester on a shared grocery-list app cuts a test account's link, retries thirty seconds later, and reports that some credentials still work. This is expected in Sign in with Claude (beta). When a sign-in connection, the lasting link between an app and a user's Claude account, ends, each token stops on its own schedule, whether the app or the user did the unlinking:

| Token | After the connection ends |
| --- | --- |
| Refresh token | Stops working at once |
| Access token | Stops working within a few minutes |
| ID token | Stays valid until it expires, 10 minutes after issue |

A test of the unlink should check the refresh token for immediate failure. It should allow a few minutes for the access token, and it should expect the ID token to remain valid until its expiry.